The eval-audit-and-sweep skill's tau2-bench reference, from Anthropic's Picking the Right Model workshop, lists two packages to install beyond tau2-bench itself. On Python 3.13, `audioop-lts` is required; without it, every `tau2 run` crashes in `voice.utils.audio_preprocessing`. The plotter that charts the sweep results needs `matplotlib`, which is not among tau2's dependencies.

```bash
pip install audioop-lts   # needed on Python 3.13
pip install matplotlib    # needed by the plotter
```